`/math-proof:siege` is a skill in the math-proof plugin for Claude Code (repository anthropics/claude-plugins-official), and it sends its questions out in waves. Running a wave means launching one worker sub-agent per query file, either `math-proof-worker` or `math-proof-worker-deep`, all in a single message. Only after every worker has returned does the orchestrating session run the bookkeeping command:

```
SCRIPT answers DIR {Q1} {Q2} …
```

`SCRIPT` stands for the skill's bookkeeping script, `DIR` for the run directory and each `{Q}` for a query file's stem. Running it earlier is ruled out because a worker still running is still writing its file.